A contiguous prefix is what a Claude Managed Agents (beta) client holds when the server sheds live-preview deltas, the `event_delta` fragments of assistant text, under load. Delivery for that event stops at some point and does not resume. This supports a guarantee: concatenate the deltas in arrival order, keyed by `(event_id, index)`, and the result is a prefix of `content[index].text` in the buffered event. The prefix may be the whole text or only its beginning.

```json
{"type": "event_delta", "event_id": "sevt_01abc...", "delta": {"type": "content_delta", "index": 0, "content": {"type": "text", "text": "Here is the summary"}}}
```